Three fields make up a minimal JSON payload for Claude Opus 5.6 on Amazon Bedrock's `bedrock-runtime` endpoint: `max_tokens`, `messages` and `anthropic_version`. The model ID stays outside the payload, in a separate argument. No Anthropic SDK is involved, because the AWS SDK for Python (Boto3) sends the payload itself through `invoke_model`. As a Covered Model, Claude Opus 5.6 has a data retention requirement that you must satisfy first.

```python
import json
import boto3

payload = {
    "max_tokens": 256,
    "messages": [{"role": "user", "content": "Name three primary colors."}],
    "anthropic_version": "bedrock-2023-05-31",
}

bedrock = boto3.client(service_name="bedrock-runtime")
response = bedrock.invoke_model(
    body=json.dumps(payload), modelId="global.anthropic.claude-opus-5-6"
)
response_body = json.loads(response.get("body").read())
print(response_body.get("content"))
```